# Timeline: the "State of Electronic Music" report, from manual research to Claude

Audience Strategies produces the annual "State of Electronic Music" report with the Night Time Industries Association. Anthropic's case study traces the following stages.

**Manual production.** Researchers handled dozens of interviews and hundreds of thousands of words themselves. Founder David Boyle said the hundreds of hours involved were hard to justify commercially. "By the end of the report creation process, we lacked the energy for the crucial advocacy phase after publication, limiting its impact," he said.

**Evaluation.** The company compared multiple AI models and selected Claude. Three things decided it: a context window extensive enough for entire interview transcripts, shareable Claude Projects whose knowledge files link live to the latest version of Google Docs, and writing that struck the team as human rather than artificially structured.

**Production with Claude.** The case study reports that creating the report took 4 weeks instead of 3 months. The writing phase alone dropped from 4 weeks to a few days.

**After publication.** Three local authority nightlife strategy documents directly cited the Claude-assisted edition, and parliamentary discussions on cultural spaces referenced it. According to the case study, this degree of governmental engagement was new to the team.

**Plans stated at the time of the case study.** Audience Strategies looked forward to bringing in historical material from previous editions for longitudinal analysis, which tracks how the industry evolves over time. It also expected Claude to help spot research gaps proactively and suggest missing perspectives. Boyle described the approach as "not replacing human expertise but amplifying it," and said that industries and communities that historically lacked resources for professional research can now tell their stories.